Nadia looks after a media company's cloud accounts and wants to make it harder for files to be copied between storage buckets using the keys that Claude sessions rely on. Her organization runs Claude Code's self-hosted Agent Proxy, which adds AWS and Google Cloud credentials to requests.

The proxy offers a `storage` type of block for this. Turning it on adds a block on S3 and Cloud Storage copies made with an AWS or Google Cloud key. The block is best-effort, so she can't count on it to stop every copy.

She pairs it with tight entries in the proxy's secrets file, giving each one the narrowest `allowed_hosts` (the list of hosts a secret may go to) it needs. Even an exact host can be shared: anyone can own a bucket on `storage.googleapis.com`.